**Q: We built our own waiting room on the Zoom Video SDK for web. The customer gets moved into the main session just fine, but the advisor's video never shows up. Why would that happen?**

The troubleshooting guide in the Zoom plugin for Claude describes this pitfall in custom waiting-room to main-session transfers and gives three likely causes. First, the advisor may not be publishing video at all, in which case the advisor's `bVideoOn` value is false. You can read that field from `client.getAllUser()`. Second, there may be an event listener race during the rejoin from the waiting session to the main session. Third, the app may have tried to attach the video too early, while the stream was still becoming ready.